**Do I need to write an adapter between my MCP server and the Claude tool runner?**

*We already have an MCP server exposing our tools, and I'm about to spend the afternoon writing glue that wraps each one for the SDK's tool runner. We're on Ruby. Is that really necessary?*

Skip the glue, because the Ruby SDK already does that conversion. The tool runner is the beta SDK helper that runs Claude's tool-calling loop automatically, and every Claude SDK that has it can turn an MCP server's tools into runner tools. That covers seven languages: Python, TypeScript, Java, Go, Ruby, PHP and C#. Use the SDK's built-in conversion, and the runner can execute the MCP server's tools in its loop without a bridge written by you.